**A bid recommendation that does not wait**

Unanswered questions do not delay the bid recommendation in Anthropic's claude-for-manufacturing plugin. The `customer-inquiry-intake` skill scores the inquiry using whatever is known, lists in `would_change_recommendation` the particular answers that would shift the result, and sets `recommendation_provisional: true`. A null should therefore never be read as waiting for the customer, because it appears only when scoring was not possible at all. These rules in the intake form contract govern the field named `recommendation`.